**Q: My understanding is that `/install-github-app` and the `/mcp` settings list simply fail in a Claude Code background session if I'm not attached. Still true?**

That describes v2.1.208 through v2.1.215, which refused both outright when nobody was attached, meaning no terminal had the session's full conversation open.

Claude Code v2.1.216 changed it. When `/install-github-app` or the `/mcp` settings list ran in a background session with nobody attached, the session appeared under `Needs input` in agent view, with a row naming the command. Agent view is the research-preview screen that you open with `claude agents`. The command still needed you present: attaching to that row and running the command again continued it.